**Reading Claude Code's messages as they stream in**

Messages from Claude Code reach a TypeScript program one at a time through an async generator, with each yielded value typed as `SDKMessage`. The object doing the yielding is more than a bare generator: it builds on `AsyncGenerator<SDKMessage, void>` and adds methods of its own. Its type name is `Query`, and it is the return value of the `query()` function in the TypeScript Agent SDK (`@anthropic-ai/claude-agent-sdk`).

```typescript
import { query } from "@anthropic-ai/claude-agent-sdk";

const result = query({ prompt: "What files are here?" });
for await (const message of result) {
  console.log(message);
}
```